When someone wants a dead-simple picture explainer of how something works, pitched at the level of a 5-year-old, the anthropics/claude-plugins-community repository on GitHub has a skill for that request. The same skill is meant to apply when a user types `/eli5 <topic>`. Both triggers are written into the skill's description, which opens with "Explain a topic like I'm a 5 year old." The skill is called eli5, it ships in the plugin of the same name, and its definition is stored at eli5/skills/eli5/SKILL.md.